**The Claude GitHub App as author**

The Claude GitHub App is the author of anything that Claude Tag opens on GitHub. When someone asks `@Claude` in Slack for a change to a granted repository, the resulting draft pull request is opened under Claude's own GitHub identity. It then shows up in the team's review queue in the same way as any other pull request.